# Growing an async Claude subscriber in three stages (Anthropic Java SDK)

An import job streams product descriptions from the Claude API and must eventually report whether each stream succeeded. The subscriber can start small. All listings print with `IO.println`, the JDK 25 form of `System.out.println`, and `params` is a built `MessageCreateParams`.

## Stage 1: receive chunks

The shortest form passes `subscribe()` a lambda that is given each chunk:

```java
client.async().messages().createStreaming(params).subscribe(chunk -> {
    IO.println(chunk);
});
```

This lambda sees chunks only. Reacting to an error or to completion takes either `onCompleteFuture()` or an `AsyncStreamResponse.Handler`.

## Stage 2: add an outcome and keep the lambda

Calling `onCompleteFuture()` after `subscribe()` leaves the lambda as it is. Inside `whenComplete`, failure is detected with a null check on `error`:

```java
client.async().messages().createStreaming(params)
    .subscribe(chunk -> IO.println(chunk))
    .onCompleteFuture()
    .whenComplete((unused, error) -> {
        if (error != null) {
            throw new RuntimeException(error);
        } else {
            IO.println("Description finished");
        }
    });
```

## Stage 3: or put both jobs in one object

The alternative is a handler. Every event reaches `onNext`, and the outcome reaches `onComplete`. Here the error is wrapped in an `Optional`, so the test becomes `error.isPresent()` and the `Throwable` is fetched with `error.get()`:

```java
client.async().messages().createStreaming(params).subscribe(new AsyncStreamResponse.Handler<>() {
    @Override
    public void onNext(RawMessageStreamEvent chunk) {
        IO.println(chunk);
    }

    @Override
    public void onComplete(Optional<Throwable> error) {
        if (error.isPresent()) {
            throw new RuntimeException(error.get());
        } else {
            IO.println("Description finished");
        }
    }
});
```

Stages 2 and 3 are two routes to the same information, so the job needs only one of them.